To read, from a Terraform configuration, the attachment between one Bundle and one place in Slack, the Anthropic Terraform provider (`anthropics/anthropic`, in public beta) offers a dedicated data source. The place is either a single Slack channel or a single Slack workspace, and each instance covers exactly one Bundle and one such target. According to its reference page, "More types of target can be added." The data source that models this attachment is named `anthropic_beta_claude_tag_bundle_target`.